**My plan: settle the case count for our Claude app's eval this week and pick repetitions later, when tuning starts. Any problem?**

For an eval that you intend to hill-climb on, meaning iterate on the app to raise its score, budget both together, because they trade off. The pass-rate's noise floor is about `1/sqrt(n·reps)`, so the case count (n) means little until you know the repetitions per case (reps). Two routes reach the same resolution. One is fifty-plus inputs with a random held-out slice, a portion set aside from the tuning. The other is fewer inputs with more reps. Choose between them now, with the noise figure placed beside the improvement you would act on.